**What to look for after saving the grant settings**

A developer on a recipe-planning product asks whether her agent can start using per-agent OAuth tokens, since the operator has saved the new settings file. One operator step remains for workload authorization grants (beta) on self-hosted Claude Managed Agents: restarting the servers.

After the restart, each server must log three things:

- Your `mcp.allowed_hostnames` list
- `workload authorization grants are signed`
- `cma-server listening`

Seeing `cma-server listening` alone doesn't meet the check, and neither does seeing all three on only one of several servers. If the logged host list differs from the settings file, check whether the environment variable `CMA_MCP__ALLOWED_HOSTNAMES` is set, because it overrides the file even when empty. Once every server shows all three, the developer can move on to giving the agent access.